**`crossSessionInbound: "refuse"` and sender feedback in Claude Code**

`crossSessionInbound: "refuse"` is one way a Claude Code session refuses inbound cross-session messages.

```
crossSessionInbound: "refuse"
```

Claude Code 2.1.238 (August 20, 2026) changed what the sender sees: messaging a refusing session on the same machine began reporting "refused" instead of a silent success. The release also handled dropped messages. When a session's inbox discards messages because of a rate limit or a full queue, it now tells the sending session, where previously the messages vanished silently.